Hoping to save a future deploy, Camila Duarte adds a guessed name for an experimental feature to every request from her pet-sitting scheduler. Her reasoning is that Claude will skip a setting it doesn't recognize.

That assumption breaks the scheduler. Experimental features on the Claude API are betas, requested by name in the `anthropic-beta` header, and an unrecognized value there isn't quietly dropped. The request fails with a `400` error of type `invalid_request_error`, so no reply comes back from the model.

The error message names two ways forward: "Please consult our documentation at platform.claude.com/docs or try again without the header." Camila can remove the header and resend the request, or look up the exact beta name that the feature's documentation gives and send that. A beta that her organization can't access would fail with a `400` too.